A Claude data export gives a person a downloadable copy of their conversation data and the user data for their account. Individual Claude users on the Free, Pro, Max, and Ultra plans can request one. Team and Enterprise plans work differently: members there can export their own data only once an organization Owner or Primary Owner has turned that ability on, and Primary Owners export the whole organization's data instead.